A publisher runs its manuscript search tool behind one MCP tunnel in Claude Enterprise, with the tunnel stack installed in two clusters. The Owner creates a new credential, tidies up by revoking the previous one straight away, and both clusters drop offline.

The cause is the order of operations. An install of the tunnel stack disconnects when its connect token is revoked, and both installs were still using the old token.

When replacing a connect token, the old one stays active throughout the switch. The Owner creates the new token and hands it over, then leaves the old token alone. The engineers move each install to the new token, and they wait until no install uses the old one. Only then does the Owner find the old token by its partial **Token** value and select **Revoke** in its three-dot menu.